Preserved thinking, which determines the earlier thinking blocks a supported Claude model can use, handles unreadable blocks quietly after a model switch. If the new model can't use a block, that block never triggers an error. The Claude API leaves it out for that request and charges nothing for it, and the reply is written without that reasoning. Claude Opus 5.5 receiving blocks from Claude Fable 5.1 is one such case.